**Worked example: a founder in London plans for Code with Claude 2026**

Suppose a startup founder based in London reads Anthropic's announcement on March 18, 2026, the day it is published. It concerns Code with Claude, Anthropic's developer conference, which is expanding that spring to three cities: San Francisco, London and Tokyo. The founder works through four questions.

*Which event is closest?* London is on the list, and Anthropic says that this is the conference's first visit there. The London date is May 19, 2026. It falls between San Francisco on May 6 and Tokyo on June 10.

*How does she get a seat?* She has to apply, and applications open that same day. In-person space is limited in every city, so Anthropic plans to pick attendees by random drawing.

*When will she know?* Anthropic says that applicants will be notified in early April. A preview of the full agenda is expected in the same period. Until then, she knows only the outline: an expanded lineup of technical sessions and talks from Anthropic engineers and from developers at startups and enterprises shipping with Claude.

*What if she is not selected?* She can register for the livestream. Anthropic states that livestream access will be available to all, and that recordings of sessions will be too, so she could watch live or catch up afterward.